A Team plan member can begin a task with Claude on the web and pick it up later on desktop or mobile. This works because, for tasks that require running code or handling files, Claude keeps the same conversation going in the cloud and then hands back the finished work. Anthropic describes this behavior as part of Unified Claude, which merges chat and Claude Cowork into one conversation.